**Reliable way to label each reply in my UI with "answered by the backup model"? Using server-side `fallbacks` on Claude Fable 5.2, Python.**

Read the usage data and the stop reason together. With the Claude API's beta server-side refusal fallbacks, an entry of type `"fallback_message"` in `response.usage.iterations` shows that the fallback model ran. That signal covers sticky turns, which carry no `"fallback"` content block and would be missed by a content scan.

Running isn't the same as answering, because the fallback model can itself refuse. Add the `stop_reason` test:

```python
fallback_ran = any(
    entry.type == "fallback_message" for entry in response.usage.iterations or []
)
if fallback_ran and response.stop_reason != "refusal":
    print(f"Served by {response.model}")
```

When both conditions hold, `response.model` names the serving model for your label. A final `"refusal"` means the whole chain refused.